An operations lead at a logistics company keeps her team's process knowledge in Scribe and wants Claude to work from it. She asks a colleague whether there is a ready-made way to link the two and where she would find it.

The answer is Scribe MCP, a listing in the Claude marketplace at claude.com/marketplace/plugins/scribemcp. Its stated purpose is to "Connect work optimization insights, mapped workflows, and Scribe guides". Those are the three kinds of Scribe material that the connection brings to Claude: the insights about optimizing work, the workflows that have been mapped, and the guides. To start, she opens the Scribe MCP listing and uses its "Add to Claude" link, which opens in a new tab.